**Q: Our team has spent a while setting up who can see what in Files.com. If I connect it to Claude, my understanding is that Claude is held to whatever my account can already reach. Have I got that right?**

Yes. The Files.com MCP connector, which brings a Files.com site into Claude, uses your existing Files.com permissions and access controls. Its Claude marketplace listing states the consequence directly: "Claude can only work with the files and folders your connected account is authorized to use." The account that you connect therefore sets the boundary. If that account isn't authorized for a particular folder, Claude can't work with that folder through the connector, and the same holds for individual files.